Priya runs endpoint security at a logistics firm whose policy says that every process on a workstation must start through the company's own startup program, which enters a sandbox and applies network controls. Developers want Claude Code, but she has noticed that it starts extra processes of its own, and a binary that skips the startup program is a policy violation.

Claude Code's corporate launcher support is built for this situation. She sets `CLAUDE_CODE_PROCESS_WRAPPER` (Claude Code v2.1.208 or later) to the absolute path of the company launcher, such as `/opt/corp/launcher`. Claude Code then runs that launcher, with the Claude Code command as its arguments, for the processes it starts from its own binary: the background service, every session hosted in agent view, and its relaunches after an update. The launcher can apply a sandbox, network controls or injected credentials. Windows ignores the variable.